`ClaudeOrganizationSettingsUpdated` is an activity object returned by the Claude Compliance API endpoint `GET /v1/compliance/activities`. Its `updates` array lists setting-change entries. The entries for project sharing, chat sharing, email updates, Claude Security permissions, built-in Artifact types, browser data import and Claude Science auto mode share one shape: an optional `type` string that names the setting, plus `current_value` and `previous_value`, each an optional boolean or null.

```json
{
  "type": "claude_ai_project_sharing_enabled",
  "current_value": false,
  "previous_value": true
}
```